**Experiment plan: finding thinking budgets for a board game rules bot**

*Setup.* A hobby site answers rules questions with Claude Haiku 4.5 through the Messages API. It uses extended thinking, a deprecated mode where each request sets `thinking.type` to `"enabled"` and gives a `budget_tokens` value. Questions fall into two groups: quick lookups ("How many cards do we start with?") and tangled disputes involving several interacting rules.

*Assumption to discard.* A large shared budget does not mean that easy questions skip reasoning. Under extended thinking, Claude Haiku 4.5 thinks at the beginning of each assistant turn, hard request or not. The lookups therefore need their own setting.

*Starting values.* Lookups begin near 1,024 tokens, the smallest budget allowed. Disputes begin at 16,000 or more. In both groups `max_tokens` stays above the budget.

*What to record for each question.*

- The budget sent.
- The value of `usage.output_tokens_details.thinking_tokens`, which tells how many thinking tokens the model used.
- The response time.
- Whether a human judge accepts the ruling.

*How to read the results.* The budget is a target, so the recorded thinking count may land well under it. Comparing the two columns shows whether a group comes close to its budget. Raise the budget in steps where rulings are weak, and expect each step to buy less improvement and add latency. Stop when the judge's scores level off.

*Limits.* Trials with budgets over 32,000 tokens go through batch processing to avoid timeouts. Each trial starts a fresh conversation, because changing the budget midway makes cached messages miss.